**There seem to be two tokens in SPIFFE federation with the Claude API. Which one does `token_lifetime_seconds` control, and do I need refresh code?**

It controls the second one. Your workload presents a JWT-SVID, the identity token issued by SPIRE or another SPIFFE implementation, to Anthropic's token exchange. The exchange returns an Anthropic access token. The federation rule's `token_lifetime_seconds` field sets how long that access token lasts:

```json
"token_lifetime_seconds": 600
```

The JWT-SVID's lifetime is not affected by this field. In SPIRE it comes from `default_jwt_svid_ttl` or an override on a registration entry.

You don't write refresh logic for the access token, because the Anthropic SDK refreshes it automatically.